**Which tool names does the Payhawk plugin for Claude list for expenses, approvals and cards?**

Payhawk's Claude marketplace listing names its tools, the operations that the plugin makes available to Claude. Grouped by their names, the expense tools include create_expense, get_expense, get_expense_report, get_expense_category and confirm_expense_subscription. On the approval and review side, the list has get_expense_approval_status, approve_or_return, complete_expense_review and add_comment. Three tools concern cards: create_card_request, get_card_request and get_card. Payhawk, a spend management platform, says that writes through the plugin are limited to what the user could already do in the Payhawk app, and that sensitive actions ask for confirmation before they run.